Subscribers to a car-wash chain log in with Claude every day, and the chain now wants drivers to register while adding its connector in Claude. The developer needs sign-ins to come back to the connector's authorization server.

Sign-up from a connector requires the OAuth app in the Claude Console to have a redirect URI that points to that authorization server. The developer first reads the registered URIs. If one already points there, nothing is added. If none does, the developer adds one on the **Settings** tab and clicks **Save changes**.

This app is live, so the change carries a risk: a new redirect URI can start a review, and the review can limit sign-in to test users. The developer reads the guidance on changing a live app before saving. Signing in with Claude is a Beta Service.